A solo general counsel keeps deal documents in local folders and has no data room or board software. He asks whether Anthropic's corporate-legal plugin is usable without those systems.

It is. The plugin can work with virtual data rooms, or VDRs (Intralinks, Datasite, Box), board portals (Diligent, BoardEffect), document storage and Slack, but none of them is required. The cold-start-interview skill, which handles setup, tells users: "You don't need all of these. Core features work with file access alone."

During setup the skill has Claude check which connectors, the links to those outside services, are in place. A feature whose connector is missing falls back to a manual alternative instead of failing silently. Without Box, for example, the user pastes documents rather than having them pulled in automatically.